A farmers-market vendor directory keeps its website, its mobile app and assorted scripts in one GitHub organization. Only the website repository should reach the Claude API from GitHub Actions, and its lead developer is considering limiting access further to approved releases.

Both limits are set through `subject_prefix` in a Workload Identity Federation (WIF) federation rule. The rule compares this value with the `sub` claim of GitHub's identity token, which encodes the repository and trigger, before the token is exchanged for an Anthropic access token.

To admit one repository and leave out the organization's others:

```json
"subject_prefix": "repo:your-org/your-repo:*"
```

Use this wildcard form only if the rule must match multiple event types, and pair it with a `ref` constraint under `claims`.

To admit only deploy jobs in one environment:

```json
"subject_prefix": "repo:your-org/your-repo:environment:production"
```

With this form, gate the `production` environment with required reviewers in GitHub.